**One promotion, one resignation**

On the same morning, a help desk technician at an architecture firm gets two tickets. One designer has been promoted and needs a different level of access in Claude. Another has resigned. The technician has only their email addresses.

The firm uses Claude Enterprise, so the Admin API can handle both tickets. In the beta announced on July 14, 2026, the Admin API offers four actions for members of a Claude Enterprise organization:

- list the members
- find one member by email address
- change a member's role
- remove someone

The technician looks up each designer by email address, changes the role of the promoted one and removes the one who resigned. Listing the members afterward shows who remains. Although the feature is in beta, requests for members need no beta header.